**`event_ids` on idle events in async tools sessions**

In a Claude Managed Agents (beta) session with async tools, a `session.status_idle` event with `requires_action` lists call event IDs in `event_ids`, and the list can include a call that the client has already started. The session goes idle this way when nothing else runs while the client's tool works:

```text
agent.custom_tool_use      E1, deploy
session.status_idle        requires_action, event_ids: [E1]
```

Here `E1` is the ID of the call's event. A client that started `E1` when the call's event arrived can ignore the idle event. Each call must run only once.